**Looking at a Claude Tag Bundle response, I figured `repositories` means "all repos" and `read_only_repositories` is a subset of it. Right?**

No, they are two separate lists, and they can't overlap. In the Claude Tag API (beta, Claude Enterprise organizations only), `repositories` is the Bundle's write access list and `read_only_repositories` is its read-only list. Write access includes reading.

```json
{
  "type": "bundle_repositories",
  "bundle_id": "capp_011CZkZjLP1cWxj5EtMmdgbq",
  "repositories": ["acme-labs/*", "acme/api"],
  "read_only_repositories": ["acme/docs"]
}
```

With this response, the Bundle lets Claude read and write `acme/api` and the repositories that the wildcard `acme-labs/*` covers, and it grants only reading for `acme/docs`. The no-overlap rule counts wildcards too: to make a repository read-only, replace any `owner/*` entry that covers it.